**Q: My wrapper logs `cse_...` IDs, my hooks log `session_...` IDs. Different sessions? How do I join them?**

They name the same session in different forms. On a Claude Code self-hosted runner (public beta, Team and Enterprise plans), the wrapper script gets `CLAUDE_CODE_REMOTE_SESSION_ID` in the tagged `cse_...` form, plus `CLAUDE_CODE_REMOTE_SESSION_UUID` in canonical UUID form for systems that key on UUIDs. Lifecycle hooks see that session as `CLAUDE_RUNNER_SESSION_ID` in `session_...` form.

You can join on the UUID variables, which match across wrappers and hooks. Alternatively, swap the `cse_` prefix for `session_`, which yields the ID shown in the session URL.